**How to run the revision check in `supplier-quote-request`**

The `supplier-quote-request` skill in the Claude for Manufacturing plugin requires that a drawing's revision in the document library match the revision on the ERP item master, the part's record in the plant's enterprise resource planning system. A disagreement is a hard stop that blocks the quote package. The skill directs Claude through these steps.

1. **Read the drawing itself.** Take the revision from the title block and ignore the filename. The skill's instruction is blunt: "Filenames lie."
2. **Read the document library.** Use the M365 metadata or the library's own record of the revision.
3. **Read the ERP item master.** Look in the place named by the `### ERP scope` section of the profile. That setting gives one of three answers: a named field, the item-ID suffix with its pattern, or not in the ERP. The location is never inferred. If no setting exists, Claude is to say that the ERP's revision location is not set and that the check could not use the ERP.
4. **Read the demand.** Open purchase orders and sales orders show which revision the current demand was ordered against.
5. **Stop on a mismatch.** When the library and the item master disagree, the work halts.
6. **Report without resolving.** Name both revisions, both sources and both dates. Choosing between them is a controlled-document question, and its owner is not the skill. In the skill's sample report, Claude asks document control to confirm which revision the sourcing action is against before anything goes to a supplier.